**Where a command's error messages end up**

If a command run by a Python Agent SDK agent writes errors to standard error, those lines arrive mixed in with its normal output as a single interleaved stream. Looking for them in the result's `stderr` key won't work, because Claude Code reserves that key for notices the tool adds. The command's complete output, errors included, is in the `stdout` key of the `Bash` tool result.

```python
def split_bash_result(result: dict):
    command_output = result["stdout"]
    tool_notices = result["stderr"]
    return command_output, tool_notices
```